**I can just call the Zoom plugin's Unity skill directly like `/start` or `/debug-zoom`, correct?**

No. The partner-built Zoom plugin in anthropics/knowledge-work-plugins lists `/start` and `/debug-zoom` among its explicit slash workflows, but the `zoom-video-sdk-unity` skill is marked as not user-invocable in its frontmatter, the metadata block at the top of its `SKILL.md` file. That frontmatter lists five trigger phrases:

```yaml
user-invocable: false
triggers:
  - "video sdk unity"
  - "zoom unity sdk"
  - "unity custom video"
  - "unity video session"
  - "unity video wrapper"
```

Every phrase contains the word "unity", paired with terms for the Zoom SDK, custom video, video sessions, or the wrapper.